**The request contract for Claude Sonnet 5.6**

Claude Sonnet 5.6 (`claude-sonnet-5-6`) places five conditions on Messages API requests. Breaking any one of them can produce a 400 error.

1. *Thinking.* Either leave `thinking` out or give it the type `"adaptive"`. In the C# and Go SDKs the field is spelled `Thinking`. Adaptive thinking, the only kind this model accepts, means the model itself determines when to think and how much. No setting switches thinking off, and no thinking budget can be assigned.
2. *Earlier turns.* A request that returns thinking blocks to the model must leave everything that precedes them as it was.
3. *Tool choice.* The accepted values are `auto` and `none`. Code that forced a tool call with `any` or `tool` needs an alternative to forced tool use.
4. *Sampling.* `temperature`, `top_p`, and `top_k` stay out of the request.
5. *Prefill.* The `messages` list (`Messages` in C# and Go) must not finish with a prefilled assistant turn.

With no budget and no off switch, one request parameter remains for influencing the amount of thinking: effort, which is set inside `output_config`. The following Python call satisfies all five conditions and sets effort to `medium`:

```python
client = anthropic.Anthropic()

response = client.messages.create(
    model="claude-sonnet-5-6",
    max_tokens=4096,
    messages=[
        {
            "role": "user",
            "content": "Analyze the trade-offs between microservices and monolithic architectures",
        }
    ],
    output_config={"effort": "medium"},
)

print(f"Stop reason: {response.stop_reason}")
for block in response.content:
    if block.type == "text":
        print(block.text)
```

After the call, the code reports the stop reason and walks through the content blocks, printing only those whose type is `"text"`. The loop matters because any Claude Sonnet 5.6 response can open with a `thinking` block.